**Q: I experimented with a custom compaction size in Claude Code and regret it. How do I undo it? My cloud sessions picked it up too.**

One command covers both:

```text
/autocompact auto
```

Running it returns the auto-compact window (the point at which Claude Code compacts the conversation) to the one tuned for your current model. It also clears the size that was saved to your claude.ai account for that model, which is the value most cloud sessions you start rely on.

The reset concerns the current model, so if you saved custom sizes for several models, switch to each one and run the command again.